A supervising attorney has an hour to check a license memo and wants to know which citations to verify first. The `/oss-review` skill in Anthropic's claude-for-legal ip-legal plugin tags each citation by where it came from, whether it is a license text, a court decision interpreting a license, or guidance from a steward such as FSF or OSI.

Citations retrieved from a connector carry `[OSI]`, `[SPDX]`, `[FSF]`, `[SFC/SFLC]`, `[Westlaw]` or the MCP tool name. Web-search citations carry `[web search — verify]`. Citations recalled from training data carry `[model knowledge — verify]`. License text read directly from the repo carries `[user provided]`. The skill warns that citations tagged `verify` carry higher fabrication risk, so those are where he starts. It also says never to strip or collapse the tags.